# Questions and answers: the computer use tool as an all-in-one option on Claude Platform

**Why is computer use described as all-in-one?**
It operates a complete desktop. Claude is given screenshots and responds with mouse and keyboard actions, which means it can drive whatever application a person could. That reach subsumes most other Anthropic-provided tools.

**If it can do so much, why not use it for every agent?**
The cost is speed. Computer use is the slowest choice because a fresh screenshot is typically required after each batch of actions. When a narrower tool covers the use case, prefer that tool.

**Which jobs justify it?**
Jobs that need arbitrary GUI interaction beyond the reach of more specific tools. Examples are legacy software lacking an API, steps that require visual verification, and workflows that cross several desktop apps.

**How is it declared in a Claude API request?**

```json
{
  "tools": [{ "type": "computer_toolset_20260801" }]
}
```

The entry carries neither a `name` nor display dimensions.

**Without dimensions, what do coordinates refer to?**
They refer to pixels in the screenshots that your application returns.

**Can some actions be withheld?**
Yes. The entry's `configs` field turns individual actions off.

**What if the task turns out to stay in a web browser?**
Use the browser use tool, whose declaration follows the same style:

```json
{
  "tools": [{ "type": "browser_toolset_20260801" }]
}
```

It also goes without a `name`, and its own `configs` field disables individual member tools, the separate tools grouped in that toolset.